**Q: We need our own batching and custom failure handling for Claude's tool calls. A colleague insists the SDK helper is always the answer. Who's right?**

Your colleague is right about the typical case, and you are right about yours. The Tool Runner in the Claude API SDKs handles responses that contain multiple tool calls and formats the results for you, which is why it is the recommended choice for most applications. Manual handling is the better fit when you need direct control over how calls run, such as custom batching, ordering or error handling. Going manual means the formatting becomes your job: one `tool_result` for each `tool_use` block, matched by `tool_use_id`, all in one user message and placed before any text content.